**Lab notebook: first endpoint session for Inference hooks**

These entries record a Claude Enterprise owner connecting an AI security server, the organization's own service that returns allow or deny verdicts for Inference hooks.

*Entry 1.* Clicked **Configure** on the Inference hooks settings page. The **Set up endpoint** dialog asked for one thing, the **Endpoint URL**, and accepts only `https://`. I had our authentication header ready, but there was no field for it yet. **Next** saved the URL.

*Entry 2.* Saving for the first time produced the webhook signing secret. It is revealed a single time, so I stored it securely before continuing. Had I lost it, rotation would have been the only remedy, as it can't be looked up later. Our server needs it now, because it checks the signature on every incoming request, the connection test included.

*Entry 3.* A second **Next** brought the endpoint dialog back with two additions, **Custom request headers** and **Test connection**. Entered one header (the limit is 16 static headers, which our server uses to authenticate the caller), ran the test, then clicked **Save**. The button on the page now says **Edit**.

*Entry 4.* The successful test displayed a round-trip time. That number is what Anthropic measured for one test request over a new connection, with the handshake counted in.

*Entry 5.* Reopened the dialog and saw only the header's name. Values are encrypted and never displayed again. I have to type every value afresh to save any header change or to rerun the test, which uses what is in the form. Changing the URL wipes the stored values so that our credentials don't reach a new destination.